**If I switch my nearest-neighbor search from Euclidean distance to dot product, will my top results for Voyage AI embeddings reshuffle?**

No. Voyage AI normalizes its embeddings to length 1, and on such vectors cosine similarity and Euclidean distance produce identical rankings, while cosine similarity is equivalent to dot-product similarity. All three functions are valid and order the results the same way. Dot product has a practical edge over cosine: it can be computed more quickly.

In Python with NumPy:

```python
import numpy as np
import voyageai

vo = voyageai.Client()
documents = ["Tides follow the moon.", "Bread rises with yeast."]

doc_embds = vo.embed(documents, model="voyage-4", input_type="document").embeddings
query_embd = vo.embed(["What causes tides?"], model="voyage-4", input_type="query").embeddings[0]

similarities = np.dot(doc_embds, query_embd)
print(documents[np.argmax(similarities)])
```